**Well-known shared issuers and federation rules**

GitHub Actions, GitLab, Buildkite, Terraform Cloud and Google are treated by the Claude API as well-known shared issuers. A workload identity federation rule on one of them must constrain tenant identity, in one of three ways: an identity-bearing claim, a tenant-pinning subject prefix such as `repo:YOUR_ORG/...`, or a CEL condition that references one of those identity claims, for example `claims.repository_owner`. The prefix below is a placeholder pattern.

```json
{
  "match": {
    "subject_prefix": "repo:YOUR_ORG/..."
  }
}
```